Predictive Site Ranking is one of the tool sets provided by Medidata's MCP, listed as the Medidata plugin in the Claude marketplace on claude.com. According to Medidata's marketplace listing, it enables Intelligent Trials customers to predict which clinical trial sites align with their enrollment goals. The listing places this use during protocol planning and names Intelligent Trials customers as the group it serves.